Saying "change my escalation threshold to Y" or "update my playbook to prefer X" is enough to have the relevant skill write the change into a user's setup. Requests like these are one way the practice profile improves over time, since output that feels wrong usually signals a position to tune. Claude explains this to the user in the note that ends the `cold-start-interview` skill of the legal-builder-hub plugin, from Anthropic's anthropics/claude-for-legal repository.